**Questions and Answers: Business Claims in the Claim-Chart Templates**

These answers describe baseline element lists in the claim-chart skill of Anthropic's claude-for-legal repository. The jurisdiction's pattern jury instruction or statute controls over them.

*How do the two Sherman Act templates differ?* Section 1 needs concerted action between two or more independent economic actors, in the form of a contract, combination or conspiracy. It also needs an unreasonable restraint of trade (per se illegal categories or rule-of-reason analysis) and an effect on interstate commerce. Section 2, monopolization, needs monopoly power in the relevant market that was willfully acquired or maintained, as distinct from growth through a superior product, business acumen or historic accident. Both lists end with antitrust injury and damages, giving § 1 five elements and § 2 four.

*What is tracing under §11 of the Securities Act?* The plaintiff's shares must be traceable to the allegedly defective registration statement. The other two elements are acquiring a security issued pursuant to a registration statement and a material misrepresentation or omission in it. The issuer faces strict liability, underwriters and directors have due diligence defenses, and statute defines the damages.

*What does trade secret misappropriation (DTSA / UTSA) require?* Under 18 U.S.C. § 1836 and UTSA § 1, the information is not generally known and gains economic value from that, the owner took reasonable secrecy measures, and it was acquired by improper means, or disclosed or used in breach of a duty of secrecy.

*Does the UTSA apply everywhere?* The template says that most states have adopted it, but not New York (common-law Restatement of Torts § 757 approach) or Massachusetts (MUTSA). It also warns that the DTSA requires an interstate nexus and that preemption of related common-law tort claims varies.